Letting one of Claude's mistakes slip through taught some users how to spot future ones. Rather than scrutinizing output more intensely or trying to master a new field at once, they redesigned their workflows and improved the practices they use for validating Claude's work. This was reported by half of the people behind 18 meaningful missed-error stories, gathered from 129 Claude Academy participants for Anthropic's Education Report on how people check Claude's work.